Marcus, a QA engineer, returns from two weeks off and notices that Claude no longer volunteers answers in his team's Slack channel. Nobody changed a setting, and no message explains the silence.

Under the default **Respond automatically** option, Claude Tag can stop reading a channel's top-level messages and the threads it isn't part of, unless the channel is attached to on-call. There are two triggers. One is message volume: Claude counts the messages posted since it last posted in the channel and can stop reading when the count gets high enough. The other is inactivity: Claude can stop if it hasn't posted or been @-mentioned there for a while. Claude posts no notice in either case.

Marcus can mention `@Claude` to get its attention again. The **Always awake** option under **How Claude participates** keeps Claude reading however quiet or busy the channel gets.